# Decision Guide: Should You Add Claude Re-ranking to Hybrid Search?

LLM-based re-ranking sends merged search results to Claude so that Claude can reorder them by relevance to the user's question. The Claude Academy course "Claude with Amazon Bedrock" adds it on top of hybrid retrieval, which combines vector search with BM25. Three questions help decide whether it belongs in your pipeline.

**Are your results badly ordered?** Hybrid retrieval works well, yet it can misorder results when users type specific terms or abbreviations. If testing shows less relevant chunks ranked above better ones on such queries, re-ranking targets exactly that problem.

**Can you accept more latency?** The trade-off has two sides:

| Effect | Direction | Reason |
|---|---|---|
| Search accuracy | Significantly better | Claude applies its understanding of context and relevance |
| Latency | Higher | The retriever must wait for Claude's response |

A pipeline in which the order of results matters more than the extra wait gains from re-ranking. One that cannot absorb the wait has to weigh that against the accuracy gain.

**What will Claude return?** The answer affects how long the wait is. Asking for full text chunks makes Claude copy entire document sections. Asking for IDs, which you assign to each chunk in advance, is much faster, because the whole reply can be a simple list such as `["1p5g", "51n3", "ab83"]`. If you adopt re-ranking, re-rank by ID; the wait for Claude remains, but the time spent copying text is avoided.